A bread-baking app guides home cooks step by step, and its custom tool named `wait` starts a countdown while dough rests. The developer now wants a slow meal-plan generator to run in the background and hopes that the existing tool can double as the pause mechanism.

It can't. Async tools on the Claude Messages API (Claude Opus 4.8 and newer models) need their own wait tool, which Claude calls when it has nothing to do until a result arrives:

```json
{ "type": "wait_20261101", "name": "wait" }
```

A custom tool named `wait` doesn't count as this tool, and `tools` can't hold both. Since the wait tool's `name` is always `wait`, the countdown tool is the one to change, for example to `start_dough_timer`. With the rename done and the entry above declared, the meal-plan call can be answered with a `tool_result` block whose `status` is `"running"`.